**What the Python SDK provides for the browser toolset**

For `browser_toolset_20260801`, the Anthropic Python SDK supplies the abstract class that a driver subclasses, and it supplies neither a browser driver nor a URL policy. The driver is your code that operates the browser. Every call passes through your checks before the driver sees it: `url_policy` runs on `navigate`, `file_policy` runs on `file_upload`, and `confirm` runs afterwards on every call. The anthropics/claude-quickstarts repository on GitHub contains an example driver for the Chrome DevTools Protocol.